Higher-throughput stages with more constrained tasks went to Sonnet 4.6, and complex reasoning went to Opus 4.7, in a multi-stage pipeline that Anthropic described in April 2026. The reasoning work given to Opus 4.7 included producing structured execution plans, resolving ambiguity and decomposing intent. This matching of Claude models to pipeline stages was the approach of Kepler, the startup that makes the Kepler Finance research platform.